Before shifting production requests from Claude Opus 4.8 to `claude-fable-5-2`, find out whether the organization's capacity plan rests on a commitment that the new model can't use. If it does, the moved traffic needs a capacity plan of its own. The commitment in question is Priority Tier, a feature that Claude Opus 4.8 supports and Claude Fable 5.2 does not.